**Designing a request form for network access**

Branch staff in a public library consortium ask for Claude's access changes by free-form email: "every branch's subdomain," or "only the opening hours part of that site." A developer wants a structured form whose inputs map onto what the platform can express.

The target is the `match` object of a domain entry, the allow or block rule in a Claude Tag Bundle. It has five fields: `hosts`, `ports`, `methods`, `path_patterns`, and `condition`.

The two sample emails translate directly. A wildcard host matches subdomains, which handles the branch request. Path patterns limit the entry to some paths, which handles the opening hours request. The form should warn that Agent Proxy, Claude Tag's network layer, refuses unmatched requests to a host whose entry allows only some methods or paths. The Claude Tag API is in beta and serves Claude Enterprise organizations only.